# Deployment runs in Managed Agents

In Managed Agents, a beta part of the Claude API, a deployment produces runs, and each run record states whether a session was created. The List Deployment Runs endpoint, `GET /v1/deployment_runs`, reads those records. Its response has two top-level fields: `data`, an array of `BetaManagedAgentsDeploymentRun` objects, and `next_page`, a cursor for fetching more results.

Each object in `data` has the type `"deployment_run"` and these fields:

| Field | Meaning |
|---|---|
| `id` | Unique run identifier, in the form `drun_...` |
| `deployment_id` | The deployment that produced the run |
| `created_at` | The time the run record was persisted |
| `agent` | Snapshot of the agent at fire time |
| `trigger_context` | What triggered the run |
| `session_id` | Populated on success, otherwise null |
| `error` | Populated on creation failure, otherwise null |

The last two fields exclude each other. A run never has both a `session_id` and an `error`, and it never lacks both, so checking either field tells you the outcome of session creation.

The `agent` snapshot holds `type: "agent"`, an `id` and a numeric `version`. Deployments pin an agent together with its version, so the snapshot is always fully resolved.

Two shapes are possible for `trigger_context`. When the deployment's cron schedule fired the run, the type is `"schedule"` and a `scheduled_at` timestamp comes with it. When someone started the run by creating a session directly against the deployment, the type is `"manual"`, and `type` is the only field.